Where a TLS-inspecting proxy asks for a client certificate in a site's place, the name to put on Claude Desktop's certificate list is the site's, never the proxy's. Sites are written as `host` or `host:port`. The pattern `*.example.com` matches subdomains and nothing else, `intranet` and other single-label names match exactly, an IPv6 address needs brackets as in `[2001:db8::5]`, and `*` alone lets every site receive a certificate. This is the `allowedEgressHosts` format, used by `builtinBrowserClientCertificateHosts`, a key of Claude Desktop on 3P (third-party deployments) that covers the built-in browser and preview panes and is settable only through machine-wide device management.